An IP paralegal at a robotics manufacturer is asked to gather proof of how the firm restricted who could see its control software, and he is unsure what counts. The infringement-triage skill in Anthropic's ip-legal plugin (claude-for-legal repository) gives him categories to sort by. In trade secret mode it divides access controls into three types: technical controls, which are role-based; physical controls, such as doors and badges; and organizational controls, meaning need-to-know. A separate measure, marking, means confidentiality legends on documents, code and data.

He can therefore group role permissions, badge arrangements and need-to-know rules under access controls, and collect examples of legends under marking. When the facts go into `/ip-legal:infringement-triage`, the skill has Claude flag which of these are in place and which are missing, without deciding whether they were reasonable.